**Q: Am I right that the inventory-planner skill uses one sales rate to predict when I run out and a separately defined one to decide how much to order?**

Yes. The inventory-planner skill in Anthropic's small-business plugin starts from two rates of units sold per day, one over the last 7 days and one over the last 28 days. From those it defines two planning numbers that must not be mixed up:

- `stockout_velocity` is the higher of the 7-day and 28-day rates. It is used for days of cover (how long stock will last) and the stockout date.
- `sizing_velocity` is the 28-day rate. It is used for the reorder quantity.

For an item selling 5.8 a day over 7 days and 4.1 a day over 28 days, `stockout_velocity` is 5.8 and `sizing_velocity` is 4.1.